When an IAM policy on Claude Platform on AWS controls the routes under `/v1/organizations/external_keys`, write `Resource: "*"` in the statement. A workspace ARN does nothing there, because these routes are governed at the account level. They handle the organization's customer-managed encryption key (CMEK) registrations, and the account-scoped actions behind them are `RegisterKey`, `GetKey`, `ListKeys`, `UpdateKey`, and `DisableKey`.